`/debug` was updated in Claude Code 2.1.71, released March 7, 2026, to toggle debug logging on in the middle of a session. The update was needed because Claude Code no longer wrote debug logs by default.

```
/debug
```

Running the command switched logging on while the session was already under way.